**Getting output in a team's own format from Claude**

Some tasks are judged by their method as much as by their result. Release notes follow a house style, a review works through a set checklist, and a status report has an expected layout. When the how carries as much weight as the what, the Claude Platform feature to use is a Skill, a packaged procedure written in a `SKILL.md` file. Claude takes in those instructions, works through the steps, and returns output shaped the way the team specified.